**An old claude.ai login doesn't count as a gateway sign-in**

Being logged in to claude.ai is not enough once an administrator requires Claude Code to use a Claude apps gateway. That requirement comes from managed settings on the machine, either `forceLoginGatewayUrl` or `forceLoginMethod: "gateway"`. Until the developer runs `/login` and completes sign-in at the gateway, a session on that machine has its requests rejected, and the message shown is `Not signed in to the Cloud gateway — run /login.`